**Q: Brand Voice plugin guidelines: how do I tell which version I have and what it was built from?**

Check the Generation Metadata block at the top. The guideline template in Tribe AI's Brand Voice plugin for Claude Cowork begins with it, and it records:

- the date the guidelines were created
- a version number, incremented from the previous one when the guidelines are updated
- the date of the previous version it replaces, if there is one
- the documents and/or conversations analyzed
- how many documents were processed
- how many conversations were analyzed
- whether a discovery report was used (Yes or No)
- an overall confidence rating of High, Medium or Low

A line such as `Overall confidence: [High/Medium/Low]` is filled with one of those three values.